An undefined `stream` variable in a Zoom Video SDK app, arriving as a silent failure, is the result of a common ordering mistake: requesting the media stream before the session has been joined.

```javascript
const client = ZoomVideo.createClient();
await client.init('en-US', 'Global');
const stream = client.getMediaStream();  // Returns undefined!
await client.join(topic, signature, userName, password);
```

The fix, given by the partner-built Zoom plugin's `build-zoom-video-sdk-app` skill, is to await `client.join()` first and only then call `client.getMediaStream()`.